`principals` is the part of `config.yaml` in the Claude Tag gateway sample (anthropics/claude-tag-wif-gateway-sample) that holds exact-match entries for agent token subjects. Pinning exact subjects there is the sample's default subject check and its strongest one, to be used whenever the use case allows. Only subjects that begin with the organization's Subject prefix, `wimse://identity.anthropic.com/org/<YOUR_ORG_ID>/agent/`, should be added. An entry has to be updated when the agent's channel is recreated.